Subscription access to Anthropic's Claude Code opened in two steps. Claude Max came first, in version 0.2.96, whose changelog entry links to https://claude.ai/upgrade. Claude Pro followed in version 1.0.11. That second release also gave users a smoother way to switch to a Claude Max plan, through a new command named `/upgrade`.